To keep a helper function short, the author of a warehouse inventory agent dropped the system prompt and tool definitions from the call that summarizes older messages. A summary needs no tools, she reasoned.

On-demand compaction on the Claude API (beta, header `compact-2026-09-04`) expects otherwise. The request with `compaction={"type": "summarize"}` should carry the same system prompt and tools as the rest of the conversation. The summarization call reads the tool definitions but never runs a tool. On a model with preserved thinking, a mismatch has a cost: the thinking in any turns that the application keeps is invalidated.

In the Python SDK she reuses the values from her normal turns. Here `SYSTEM` is the agent's usual prompt and `history` its messages; its usual tool definitions belong on this call as well.

```python
summary = client.beta.messages.create(
    model="claude-opus-5-6",
    max_tokens=16000,
    system=SYSTEM,
    betas=["compact-2026-09-04"],
    messages=history,
    compaction={"type": "summarize"},
)
```